**I'm new to this and working through Claude Academy's room-booking MCP server. In this snippet from `find_available_rooms`, what are `api` and `httpx2`? Are they special MCP keywords?**

```python
try:
    rooms = await api.get("/rooms")
except httpx2.RequestError:
    raise ToolError(
        "The booking API isn't responding. "
        "Tell the staff member to try again later."
    )
```

They describe how the tool reaches the booking system. `api` is the tool's connection to the booking API, so `api.get("/rooms")` calls that API for the rooms. `httpx2` is the library that provides the connection. The tool catches `httpx2.RequestError` to handle the case where no response arrived from the API. `ToolError` is the piece that belongs to version 2 of the MCP Python SDK: raising it replaces the library's exception with a message that Claude receives.